**toolUseId (Claude on Amazon Bedrock)**

`toolUseId` is a unique identifier found inside the `toolUse` part, the structured content part through which Claude on Amazon Bedrock asks for a tool to be run. It sits next to `name` (the tool to call) and `input` (the arguments). Your application should hold on to it while running the tool function, because the value is needed when the tool's result is sent back to Claude.